# How to handle Claude API errors without an SDK

A client that calls the Claude API over plain HTTP has to parse errors and manage retries on its own. These steps cover that work.

**1. Parse the JSON body.** Errors always arrive as JSON. The top-level `error` object always holds a `type` and a `message`, and a `request_id` field helps with tracking and debugging.

```json
{
  "type": "error",
  "error": {
    "type": "not_found_error",
    "message": "The requested resource could not be found."
  },
  "request_id": "req_011CSHoEeqs5C35K2UUqR7Fy"
}
```

Write the parser to tolerate unfamiliar values. The API versioning policy allows the values in these objects to expand and new `type` values to appear.

**2. Look for an error code.** One `type` can cover several causes, and some errors name the specific one in `error.details.error_code`. On the Messages API, for instance, a 429 `rate_limit_error` caused by the monthly spend cap carries `enforced_spend_limit_reached`, which separates it from a 429 caused by a rate limit. The API reference lists the codes under `ErrorDetails`.

**3. Fall back gracefully.** More codes can be added over time. When the code is missing or unknown to your client, branch on the `type` or the HTTP status.

**4. Retry the way the SDKs do.** Follow the `x-should-retry` and `retry-after` response headers, use backoff, and set a retry limit. As a reference point, the SDKs wait for the time that `retry-after` gives and otherwise back off exponentially from 0.5 to 8 seconds.

**5. Keep requests under the size limits.** The first-party Claude API accepts up to 128 MB on the Messages API, 128 MB on the Token Counting API, 256 MB on the Batch API, and 500 MB on the Files API. Anything larger gets a 413 `request_too_large` error, which Cloudflare returns before the API servers see the request.